Whether to help with submitted work afterward is left to the contributor in the claude-code-playground project, a GitHub repository owned and managed by Anthropic, PBC. Three options are open: giving support at no cost, charging a fee for it, or giving none. Support is expected only as far as the contributor wishes to offer it. This choice comes from section 6 (Support and Warranties) of the project's Individual Contributor License Agreement v2.2.